**Q: What triggers "output_config.effort 'xhigh' is not supported when thinking is disabled on this model"? `xhigh` is a valid effort level, as far as I know.**

The combination is the problem. Some Claude models limit effort once thinking is turned off, whether you turned it off with `thinking: {"type": "disabled"}` or with `thinking: {"type": "between_tools"}`. On those models, setting `output_config.effort` to `xhigh` or `max` while thinking is off makes the Claude API return a 400 `invalid_request_error`:

```text
output_config.effort 'xhigh' is not supported when thinking is disabled on this model. Use effort 'high' or below, or enable thinking.
```

Either stay at `high` or below with thinking off, or keep the higher effort and omit the `thinking` field or send `thinking: {"type": "adaptive"}`.